# Troubleshooting access for a Claude Tag Google Cloud identity connection

These entries cover Claude Tag connections where Claude reaches Google Cloud through workload identity federation.

**Claude's console won't take my service account address.** Only addresses shaped like `<name>@<project>.iam.gserviceaccount.com` are accepted. The default App Engine and Compute Engine service accounts therefore can't be used. Make a dedicated service account, in whichever project suits you, with just the roles Claude needs and nothing that lets it create keys or mint more credentials.

**Claude reached a project that isn't in our Google Cloud organization.** This is the default behavior: any project that grants the identity access is within reach. To restrict it, create and bind a Principal Access Boundary policy naming your organization, folders or projects. Google Cloud then denies covered permissions on resources outside all of the identity's policies, no matter what roles those resources hand out. Skip the policy if cross-organization access is intended.

**The boundary is bound, yet an outside call still succeeded.** Compare the permission with Google's list for the policy's enforcement version. Only listed permissions are blocked, and the identity can keep using the rest outside your organization.

**BigQuery public datasets stopped working after we bound the policy.** A boundary removes access to Google-owned public resources. Make the identity eligible for resources in the Google-owned organization to restore them.

**Claude needs to call models. Should we add `roles/aiplatform.user`?** No. The **Agent Platform User** role includes `aiplatform.customJobs.create` and further permissions that run code. That permission lets Claude launch a custom training job even when it lacks `iam.serviceAccounts.actAs`, and such code could obtain a Google credential that works outside Claude. Build a custom role with `aiplatform.endpoints.predict` and grant that.